`Init:Error` or `Init:CrashLoopBackOff` on a new pod during a Helm rollout of a Claude Enterprise MCP tunnel means reading the log of the `check` container:

```bash
kubectl -n mcp-tunnel logs <pod> -c check
```

A certificate error in that log calls for going through the causes of `tls handshake failed`. Any other error names a value, which you correct before applying the change. Use your own install name in place of `mcp-tunnel` if it differs.